Kwame founded a small design and development studio and is looking at the Claude Team plan. He worries that limits on spending, adding people himself and seeing how the coding tool is used might be reserved for larger customers.

Those three features come with both plans. Anthropic states that Claude Team and Claude Enterprise each include granular spend caps, self-serve seat management and Claude Code usage analytics. Spend caps are spending limits set for the organization and for individual users. Self-serve seat management lets admins buy and allocate seats in the admin panel. The analytics report on Claude Code, Anthropic's coding agent, with metrics such as suggestion accept rate. Kwame therefore gets all three on Team and doesn't need Enterprise for them.